**Q: I'd like to gather materials before sitting down with the litigation-legal cold-start interview. What topics does the profile cover?**

The house practice profile, which the cold-start interview of Anthropic's litigation-legal plugin (anthropics/claude-for-legal) writes and applies across every matter, has three pillars.

Risk calibration covers appetite, materiality thresholds, reserve/disclosure triggers, settlement authority, insurance profile and a severity-likelihood matrix.

Landscape covers the company, geographies, regulated status, dispute patterns, frequent adversaries, the outside counsel bench and internal stakeholders.

House style covers the board/audit committee memo format, the reserve memo format, outside counsel directive style, privilege conventions and escalation norms.